**Who skips checking end-customer ZDR eligibility themselves?**

Before offering zero data retention (ZDR) on certain models, a company on Claude Platform normally works out which of its customers, known as end customers, are eligible. One case is different. When Anthropic has informed you that your end customers send their applications to Anthropic directly, you don't check eligibility yourself. The instructions to follow in that case are called "Let end customers apply for zero data retention."